**Q: A user pasted a `skill://` URI that never showed up in `skills/list`. I assume my host should reject it as unknown?**

It should accept it. A server's `skills/list` result may be empty or partial, so the non-normative host guidelines of SEP-2640 (MCP Skills Extension, created 2026-04-23) say a host should take skill URIs it has never seen listed, whether they come from the user, server instructions or another skill. No extra tool is needed: when `read_skill`, the skill-loading tool, names a server and URI pair that the registry lacks, the host calls `skills/get`. That returns the same entry a listing would have carried, so the skill is registered, verified and approved on the same terms as a listed one. A server that does not serve the URI as a skill answers with an error.